A lab-notebook assistant for chemistry researchers calls Claude through Amazon Bedrock. Sessions grow long and are cached, so each time the developer's code retries a refused request on a different model, that model's cache has to be written from scratch, and cache writes cost more than reads.

Fallback credit, in beta on the Messages API, fits this case. A refusal returns a token, and a retry that sends it is billed at the read price for the part the first model read from its cache.

On Amazon Bedrock, the feature requires one of two beta headers: `fallback-credit-2026-07-01` or `fallback-credit-2026-06-01`. The same pair applies to Amazon Bedrock (bedrock-runtime) and to Claude Models on Google Cloud (Google managed). The developer picks `fallback-credit-2026-07-01`, sends it on the original request and the retry, and copies `fallback_credit_token` from the refusal. On these platforms the token is bound to the caller identity, since there are no workspaces.